A nightly scheduled task that summarizes support tickets finished even though the provider reported its model as overloaded. Dinesh, who administers Claude Desktop on third-party (3P) for the support team, wants to know where the run could have gone.

In Claude Desktop 20.10192.0 or later, a scheduled task's run continues on another model from the `inferenceModels` list when its model is overloaded. The region or gateway route, read from the parts of the model ID around the model's name, limits the choice. Claude Desktop switches only to IDs with matching parts. If the task was on `eu.anthropic.claude-opus-5`, it continued on another `eu.anthropic.` model. The exception is a task on a `global.anthropic.` model, which can continue on any ID in the list. The same switching covers project chats and the other chats and tasks of a project that has one. Other chats, tasks, and Code sessions keep their model.